A script that reports success as soon as its Claude batch finishes can hide failed requests, because a completed batch may include requests that did not succeed. Each result names its own outcome in `result.result.type`, and the batch object carries totals in `request_counts.succeeded` and `request_counts.errored`. Both are worth reading once the Message Batches API shows `processing_status` `"ended"`. This TypeScript SDK loop lists the non-successes, where `client` is the SDK client and `messageBatch` came from `client.messages.batches.create()`:

```typescript
for await (const result of await client.messages.batches.results(
  messageBatch.id,
)) {
  if (result.result.type !== "succeeded") {
    console.log(result.custom_id, result.result.type);
  }
}
```